**How do I confirm company-account gateway sign-in works in Claude Code?**

*I've deployed `inferenceIdpOidc` and registered the client with our identity provider. What's the quick test before I tell everyone?*

Ask one developer on Claude Code v2.1.347 or later to sign in to the LLM gateway with their company account, then have them run this in the session:

```
/status
```

Look for the line labeled `Gateway sign-in`. When the sign-in has gone through, that line names the developer's account. Pick someone whose machine has already received the sign-in settings, and check their version first, since releases before v2.1.347 ignore `inferenceIdpOidc`.